The treasurer of a mid-sized exporter holds bonds, has borrowed with a swap attached and is paid in foreign currency. He assumes that a Claude plugin with "derivatives" in its name deals only with options, and asks a colleague whether it is worth a look.

It is broader than he thinks. Pyvar Derivatives, listed in the Claude marketplace on claude.com, describes itself in one line: "62 functions: BS/Heston/SABR/Dupire/LSM, exotic options, bonds, IRS/CDS, FX". The first group names pricing models, with BS standing for Black-Scholes. The remainder names the instruments covered: exotic options, bonds, interest rate swaps (IRS), credit default swaps (CDS) and foreign exchange (FX). Bonds, IRS and FX are the three that match his holdings. The listing's "Add to Claude" button is how he would add the plugin.